Over two weeks, Kenji has handled nine tickets about the same misaligned button in a school's parent portal. Each one is cosmetic and doesn't affect functionality, so each was filed as P4, the Low priority level. He asks himself whether something this minor is worth raising with anyone.

According to the `/ticket-triage` skill in Anthropic's customer-support plugin, it is. The last of its triage best practices reads: "Flag patterns — if you're seeing the same issue repeatedly, escalate the pattern even if individual tickets are low priority". The thing to escalate is the recurrence itself, and the low rating of each single ticket is no reason to hold back. The skill's priority escalation triggers point the same way, since multiple customers reporting the same issue is one of the conditions for automatically bumping priority up. Kenji escalates the nine reports as one pattern.